**Plan: run Claude fast mode through the Batch API so the 50% discount offsets the premium. Works?**

No. Fast mode, the premium-priced option for up to 2.5x higher output tokens per second, is not available with the Batch API, so the batch discount can't offset its price.

Two other modifiers do apply on top of fast mode prices. The first is prompt caching, with writes at 1.25x (5-minute) or 2x (1-hour) and reads at a multiplier that differs by model. The second is data residency, which adds 1.1x for US-only inference on Claude 4.6 and later models.

For example, Claude Opus 5.6 fast mode input is $8 per million tokens. With `inference_geo: "us"` on the Claude API, it becomes $8.80.